**Timeline of a labor rate in Claude for Manufacturing onboarding**

This sequence follows one commercially sensitive value through the `onboarding` skill of the Claude for Manufacturing plugin. The skill's other three commercial values, which are burden rate, margin rules and downtime cost per hour, follow the same rules.

1. **Environment check.** Claude is instructed to check the four `MFG_*` environment variables by name and not to print them. If the rate is set there, it is recorded as *set in environment* and the question is skipped.

2. **The question.** Otherwise the skill asks for the actual value, and not merely for a pointer to whoever holds it.

3. **A deferral, if needed.** "I'd have to ask" is expected and counts as a complete answer. A marked placeholder is recorded with its assumption, and the gaps list, which tracks what setup still lacks, names the rate but never carries its value.

4. **Attribution.** When a value is given by someone who has not identified themselves, the skill asks who should be recorded as its source. Inferring the name is not allowed.

5. **A single display.** The approval draft shows each value under the heading "Commercial rates — internal, check these before you say yes". No other part of the conversation restates the number, including the question that asks for the yes.

6. **The write.** Only an explicit yes saves the rate to the plant profile, where it is marked confirmed and carries the person's name and the date.

7. **Confirmation by name.** The follow-up message reads along the lines of "labor rate is confirmed in the plant profile", with no figure attached.

8. **A late arrival.** If the rate was a placeholder and the real value comes later, for instance through "update our labour rate", it becomes confirmed and drops off the gaps list.